What `defer_loading` value does `search_events` get in the toolset below, given that its entry never mentions the option?

```json
{
  "type": "mcp_toolset",
  "mcp_server_name": "google-calendar-mcp",
  "default_config": {"defer_loading": true},
  "configs": {"search_events": {"enabled": false}}
}
```

The answer is `true`, taken from `default_config`, while the tool itself is disabled by its `configs` entry. Every other tool on this Model Context Protocol (MCP) server is enabled and also has `defer_loading: true`. The beta MCP connector of the Claude Messages API resolves each field separately, a behavior known as configuration merging.